Priya manages marketing for a regional theatre, and her season announcement is written. Her remaining worries are practical. She wants to confirm that the sender is ready, see a trial copy, keep the final say over timing, and later learn which of two subject lines works better. Her developer colleague also wants to work with Poptin programmatically.

The listing for Email Campaigns - Automations.app, a Claude marketplace plugin with 14 skills for Poptin email campaigns, names each of these later stages. It says the plugin covers checking sender readiness, personalizing safely and sending a test. Scheduling is described as happening "with explicit approval", which matches Priya's wish to decide herself. For measurement, the listing names comparing campaign analytics and designing A/B tests, and for her colleague, using the documented REST API.

Because the plugin is instruction-only, the theatre connects Poptin separately.